While adding logging to a claims status endpoint, Mei asks Claude for more detail, and the resulting edit logs a customer's name. Her team's API standard forbids that, and she would rather not have to spot such lines herself.

Claude Academy's example covers this with a Claude Code hook, a command that runs after each edit to a file in `claims-api/routes/`. It backs rule 4 of the `secure-api-review` skill, which says that fields tagged pii must never appear in logs or error messages. After the offending edit, the hook exits with code 2 and Claude sees this message:

```text
secure-api-review rule 4: a pii field reaches a log or an error message.
claims-api/routes/status.py:10: policy_holder_name
```

The first line names the broken rule. The second gives the file, the line number (10) and the field (`policy_holder_name`). The hook can't reverse the edit, but Claude can now fix that line.